Fewer cloud resources means less to maintain, so the solo infrastructure engineer behind a legal-news digest would happily skip creating a storage bucket. The digest runs on Claude Opus 5.6 through Amazon Bedrock, and the company is preparing to adopt Anthropic's enterprise safeguards.

Skipping may be possible, under one condition. Enterprise Frontier Safeguards (EFS) on Bedrock, currently in beta, normally goes live only after the customer connects its own Amazon S3 bucket. For Claude Opus 5.6, a bucket isn't needed if AWS confirms that zero data retention is on for that model.

The order of work follows from this: look into how data retention works for Claude Opus 5.6 on Bedrock before EFS setup begins, and drop the bucket only with AWS's confirmation in hand. Other models need their own question to AWS.